Workflows built today are meant to carry forward as Trepp's coverage deepens, and the reason Trepp gives is that each new tool plugs into the framework already in use. Trepp also says the extension work is continuous and spans the data, knowledge and analytics layers alike. The product these statements describe is TreppMCP, a connector listed on the Claude marketplace.